**Q: Our home directory is shared by several machines. Before I move the old `.config.json` to fix Claude Code's "Two Claude Code config files exist" message, is there anything special about that setup?**

Yes: update first. Every host that shares the home directory needs Claude Code at the version named in the message, or a later one, before you move anything. The message puts it like this:

```text
if several hosts share this home, first get every host to version 2.1.319 or later, since an older one can write a moved .config.json back
```

Here 2.1.319 is the example's number, so go by what your own message prints. After updating, stop Claude Code on all hosts, move the unwanted file, and start nothing until no host lists it.